**Q: I'm new to administering Claude Desktop on 3P. Which connectors come inside the app, and what do I call them in the config?**

Claude Desktop on third-party (3P) deployments bundles three built-in MCP servers. You select one by its value in the `server` field of a `managedMcpServers` entry:

- `microsoft365` gives Claude Outlook mail and calendar, OneDrive, SharePoint, and Teams, through Microsoft Graph.
- `websearch` provides web search through Brave, Tavily, Exa, or a search endpoint that your organization hosts.
- `github` reaches repositories, issues, pull requests, and other GitHub data, on github.com or GitHub Enterprise Server.

Each one needs a Claude Desktop version that includes it.